The full text “The Claude Platform organization on this account is already managed under another Verification Portal profile” is one of two messages that explain why **Refresh** didn't link a Claude Platform organization. It comes up on a linked cloud account, which is an AWS account, Google Cloud project, or Azure subscription linked in the Verification Portal. One way forward is to sign in as an admin of the Claude Platform organization that the message refers to. Contacting Anthropic support is the other.